**Q: Our Owner handed me two tokens for the Claude Enterprise MCP tunnel. Which one goes where?**

They belong to different components of the tunnel stack. The connect token is for `tunnel-client`, the tunnel client, which uses it to open outbound connections from your network to Anthropic. The setup token is for `setup`, the setup component, which uses it to add its certificate authority (CA) to the tunnel so that Anthropic can verify the proxy's certificate.

These two tokens account for half of the tunnel credentials. The other two items are the CA itself and the server certificate of the proxy, `mcp-proxy`, which that CA signs. Tokens and certificates carry expiry dates that you should track.